A learner looking for a summary of the 4Ds (Delegation, Description, Discernment, Diligence) in student contexts will find it in the 2 lessons titled "Introduction and AI Fluency Framework". Applying the 4D framework to course design and learning materials is handled by another 2 lessons, "AI Fluency applications for educators". Together these two parts make up Claude Academy's "AI Fluency for educators" course.